**Making a gate that always holds**

Starting Claude in a subfolder means a hook defined in project settings does not run, so a gate placed there can be missed. A gate that has to apply without exception needs a home that individual engineers cannot turn off, and that home is Claude Code's managed settings, which the platform or IT admin owns. Ordinary team hooks, the scripts that allow, ask or block before Claude acts, can stay in git in `.claude/settings.json`. This split between team hooks and non-negotiable hooks is laid out in Anthropic's "The AI-native SDLC playbook".